**How to set up the Claude and ElevenLabs clients for a Python voice assistant**

These steps follow the Claude Cookbook notebook "Low latency voice assistant with ElevenLabs", in which Claude writes the replies and ElevenLabs handles speech.

**1. Store both keys.** You need one key per service: `ANTHROPIC_API_KEY` and `ELEVENLABS_API_KEY`. Copy `.env.example` to `.env` and put your actual keys in it. `load_dotenv()` from `dotenv` loads the file, and `os.getenv` reads each value.

**2. Build one client per service.**

```python
import io
import os
import anthropic
import elevenlabs
from dotenv import load_dotenv

load_dotenv()
ELEVENLABS_API_KEY = os.getenv("ELEVENLABS_API_KEY")
ANTHROPIC_API_KEY = os.getenv("ANTHROPIC_API_KEY")

elevenlabs_client = elevenlabs.ElevenLabs(
    api_key=ELEVENLABS_API_KEY, base_url="https://api.elevenlabs.io"
)
anthropic_client = anthropic.Anthropic(api_key=ANTHROPIC_API_KEY)
```

**3. See what ElevenLabs offers and choose a voice.** Each model exposes `name` and `model_id`, and each voice exposes `name` and `voice_id`. The notebook takes the first voice in the list for the assistant's responses.

```python
for model in elevenlabs_client.models.list():
    print(f"{model.name}: {model.model_id}")

voices = elevenlabs_client.voices.search().voices
for voice in voices:
    print(f"{voice.name}: {voice.voice_id}")

VOICE_ID = voices[0].voice_id
```

**4. Produce a test utterance.** The notebook simulates the user's input by synthesizing a greeting with ElevenLabs text-to-speech. The call returns the audio in chunks, which are collected in an in-memory `io.BytesIO()` buffer.

```python
audio = elevenlabs_client.text_to_speech.convert(
    voice_id=VOICE_ID,
    output_format="mp3_44100_128",
    model_id="eleven_v3",
    text="Hello, Claude. ",
)
audio_data = io.BytesIO()
for chunk in audio:
    audio_data.write(chunk)
```

At this point `audio_data` holds the stand-in user speech, ready for transcription, and `anthropic_client` is ready to send the transcript to Claude.